**Page text influences the next action**

Anything displayed on a webpage, injected text included, feeds into what a supported model like `claude-sonnet-5-6` does next while browsing. Hostile content may attempt to trigger an action with real effects, pull files off the host, or contact internal services. For that reason, keep a driver for the Python or TypeScript browser toolset (beta) on a throwaway browser until all six safeguards exist: a URL policy, intercepted requests, egress policy, upload and download confinement, `confirm`, and an isolated host for each session.